Emergency medicine is represented among the speakers of Anthropic's webinar "Claude Code for Healthcare: How Physicians Build with AI" by a physician who co-founded both MDCalc and Offcall. Anthropic names him as an example of a healthcare professional who creates clinical applications with Claude Code. That speaker is Graham Walker, MD.